A pathology lab manager has boxes of scanned slides stained with H&E, the routine histology stain, and a collaborator keeps asking where particular proteins sit in those tissues. Nobody measured that at the time. She wants to know whether a tool that works inside Claude could fill the gap from the images alone.

Strand AI offers such a connector, listed in the Claude marketplace under the line "Predict spatial proteomics from H&E histology slides." The company describes its work as building AI models that predict missing biological readouts from data researchers already have, which fits her case: the slides exist and the protein information does not. She can connect it from the listing's "Add to Claude" button. The slides she uploads must be de-identified, and the connector is for research use only, not for clinical or diagnostic procedures.